**Mandatory, optional and limited-choice arguments for a Claude tool**

A weather lookup can't work without a place, can do without a temperature unit, and understands only two units when one is given. For the Claude API tool `get_weather`, those needs translate into JSON Schema keywords. Both `location` and `unit` are declared under `properties`, each with a `type` and a `description`. The line `"required": ["location"]` makes the place mandatory and omits the unit, while `"enum": ["celsius", "fahrenheit"]` restricts what `unit` may contain. All of this lives in the tool definition's `input_schema`.